**Who sets internal use or customer use outside the portal**

Getting an organization marked for internal use or customer use takes a request to the account team, or to support, when the company runs on Claude Platform on AWS or on Claude Models on Google Cloud (Anthropic managed). The reason is that the Verification Portal on those platforms has no prompt about how an organization is used. The request is part of finishing setup after approval for Enterprise Frontier Safeguards (EFS), a beta program, and comes before the company goes on to EFS or to the data retention exemption.